**Less maintainer wording, new installation docs**

User-facing docs lost some of the wording aimed at maintainers, and skill metadata became tighter, in an edit logged as "tightened skill metadata and reduced maintainer-facing wording in user-facing docs". A separate entry covers new material: "added Claude-facing installation and connector documentation". These two lines sit under the "Unreleased" heading in `CHANGELOG.md` of the partner-built Zoom plugin for Claude, located at `partner-built/zoom-plugin` in the anthropics/knowledge-work-plugins GitHub repository.